Before it subscribes to any events, an app hosted in the Zoom Client has three things to do: set up its SDK capabilities, read its running context, and then read the context and status of the engagement. Subscriptions come fourth, and the fifth step is keeping state scoped to the engagement. The partner-built Zoom plugin for Claude gives this sequence in its Contact Center web reference, under the heading Contact Center App Runtime (Zoom Client).